**Troubleshooting: search can't find content in a Claude Enterprise organization with CMEK**

*Symptom:* Your Claude Enterprise organization uses a customer-managed encryption key (CMEK), and a member searches for words from a chat, project file, or Cowork session that they know exists. Nothing comes back.

*Check 1: Is it a Cowork session in the cloud?* With CMEK, these sessions aren't indexed, and the same holds for cloud runs of scheduled tasks. Only the title is matched. Words that appear solely in the body of the session won't find it, so have the member search for words in the title.

*Check 2: Was the item created on the day the key was added?* Anything added that day might stay out of search results until its next update. Compare the item's creation date with the date of key setup.

*Check 3: Did key setup happen before December 10, 2026?* If so, see whether the item was added after setup and before December 10, 2026. Content from that window might also be absent until it is next updated. This check doesn't apply when the key was added on or after that date.

*What changes the result:* For checks 2 and 3, the gap lasts until the content is updated. A chat or project file updated after the key has taken effect gets indexed under your key. Check 1 has a different cause, because cloud Cowork sessions aren't indexed at all in a CMEK organization, and title matching is the expected behavior for them.